# Worked example: a Python tool that sends Claude an image and a caption

Suppose an agent built on the Claude Agent SDK in Python needs to show Claude a picture hosted on the web, along with a line saying where it came from. A custom tool defined with the `@tool` decorator can do both in one result.

A first idea might be to put the address into the image block and let the SDK download it. That isn't possible, because an image block has no field for a URL. The bytes must be carried inline, so the handler fetches the address, reads the response body, and base64-encodes it before it returns.

```python
import base64
import httpx
from claude_agent_sdk import tool


@tool("fetch_image", "Fetch an image from a URL and return it to Claude", {"url": str})
async def fetch_image(args):
    async with httpx.AsyncClient() as client:
        response = await client.get(args["url"])

    return {
        "content": [
            {"type": "text", "text": f"Image fetched from {args['url']}"},
            {
                "type": "image",
                "data": base64.b64encode(response.content).decode("ascii"),
                "mimeType": response.headers.get("content-type", "image/png"),
            },
        ]
    }
```

The `data` value is a string of raw base64. Adding a `data:image/...;base64,` prefix would be wrong, since the field takes the encoded bytes alone. The `mimeType` field is required; here it comes from the response's `content-type` header and falls back to `image/png`. Other typical values are `image/jpeg`, `image/webp`, and `image/gif`.

The caption and the picture share one `content` array. That array takes `text`, `image`, `audio`, `resource`, and `resource_link` blocks, and a single response is allowed to mix them.